Upgrading from Claude Opus 4.6 to its April 16, 2026 successor leaves the listed price at $5 / $25 USD per million tokens (MTok). Two things do differ from Opus 4.6: the tokenizer is updated, and the API has breaking changes. Anthropic's migration guides should therefore be read before the switch. The newer model, aimed at complex reasoning and agentic coding, is Claude Opus 4.7.